# Blocking a script until a person finishes OAuth

A script that has passed an MCP server login to a person needs to hold until the login is done. The MCP Inspector CLI does this by repeatedly checking its state file for a token belonging to `--server-url` and injecting the token once it shows up. You set a limit in seconds, and reaching it ends the run with `auth_wait_timeout` and exit code `3`. The limit is the argument to `--wait-for-auth`.

```bash
mcp-inspector --cli --transport http --server-url https://api.example/mcp \
  --wait-for-auth 120 --method tools/list
```